After upgrading its build tools, a hotel group notices that the chat alert from its concierge-agent check now arrives with a blank reason. The check stores the result of a failed lookup in a variable and posts it:

```sh
MSG=$(ant beta:agents retrieve --agent-id bogus --transform-error error.message -r)
```

The behavior follows the version of the `ant` CLI, the command-line tool for the Claude API. Before 2.17.0, `ant` wrote the error message to stdout, which `$(...)` captures. From `ant` 2.17.0 the message goes to stderr, together with the method, URL and status of the failed request, so the variable no longer receives it.

On 2.17.0 or later, adding `2>&1` inside the substitution captures the message, and the method, URL and status come along with it. A script shared across machines has to account for which `ant` version each one runs.